**Doesn't Claude Managed Agents lock a memory store while a dream is reading it? I thought I'd get a 400 if I tried to archive it.**

There is no such lock. The 400 you're thinking of applies to archiving the dream itself while it is `pending` or `running`; it doesn't cover the dream's stores. A dream (research preview) reads a memory store and past sessions and never deletes or modifies them, but it depends on them staying available.

Archive or delete the input memory store mid-run and the dream fails with `input_memory_store_unavailable`. Delete one of the input sessions and it fails with `input_session_unavailable`. Leave the inputs in place until the status is `completed`, `failed` or `canceled`.